**A decision the network team is waiting on**

A cinema chain is linking its showtime database to Claude Enterprise. The office gateway decrypts outbound traffic, and the network team has sent a one-line question: decrypt everything from these servers, or leave something out?

With an MCP tunnel behind a forward proxy that intercepts TLS, the answer settles which tunnel tokens the proxy can read. There are two choices.

- **Exempt the tunnel client.** The proxy sees only the setup component's requests and its setup token. The connect token stays hidden. Two hostnames need an exemption.
- **Inspect all connections.** The proxy can read the setup token and the connect token, and it needs WebSocket settings.

Trust decides it. Inspecting all connections is only for a forward proxy that the chain trusts with both tokens; otherwise it shouldn't be used. A holder of both can impersonate the stack's proxy, so the setup token is revoked after setup.